`zoomSdk.getMeetingUUID()` is a Zoom Apps SDK call that returns an ID unique to each meeting instance and consistent across all participants, according to the Zoom plugin's Collaborate mode guide. Those two properties let the `meetingUUID` value serve as the room identifier for state synchronization. The guide's suggested uses include a Socket.io room, a Y.js document name and a Redis key.

```javascript
const { meetingUUID } = await zoomSdk.getMeetingUUID();
```